Zapier's product marketing team uses Claude Cowork to prototype new homepage messaging before involving design or engineering, as described in Anthropic's guide "Deploying Claude across your organization." The team gives Claude the existing homepage as a baseline, loads a custom skill that encodes its voice, positioning intent and page-structure conventions, and asks for a revised concept in a new direction. Claude navigates to the live page, identifies the core modules and generates an HTML mockup. The person running the task stays in a review loop and gives directional edits.